A locksmith training app gets a normal-looking answer from the Claude API, tries to continue from it seconds later, and receives a 404 `thread_not_found`. Expiry can't be the cause, since only seconds passed. The app combines server-side `fallbacks` with a message thread, the beta Messages API feature that keeps a conversation on the server (header `message-threads-2026-08-12`).

Look at `usage.iterations` in that answer. A `fallback_message` entry there means a fallback model wrote the response. A message thread keeps one model, so the API doesn't store such a response, and there is nothing under its `id` to continue from.

Check each response for a `fallback_message` entry instead of relying on the 404, which doesn't say why the thread couldn't be continued. When the entry appears, send the full conversation from your own copy, with that response and your next message, in a new create request that keeps the server-side fallback beta header.